**Worked example: re-verifying a skill that bundles 16 CFR 312**

Suppose an author maintains a community skill for legal-builder-hub, the plugin in Anthropic's claude-for-legal repository that installs community legal skills. The skill keeps a PDF of 16 CFR 312 under `references/`. Because it bundles content keyed to current law, its `SKILL.md` frontmatter declares freshness with the four fields the hub asks for: `last_verified`, `freshness_window`, `freshness_category` and `verified_against`.

```yaml
last_verified: 2026-04-15
freshness_window: 6 months
freshness_category: regulatory
verified_against:
  - https://www.ecfr.gov/current/title-16/part-312
```

The URL fits the hub's rules for `verified_against`. It uses `https://` (`http://` is also accepted) and has a hostname and a path. The list may hold up to 10 entries of up to 2,048 characters each, and any query string or fragment would be stripped before display.

**The check.** The author opens the eCFR link and compares it with the PDF. This act is what `last_verified` records. The field does not mean the last edit or the last commit; it means the last time the author opened the `verified_against` URLs and confirmed that the bundled references still reflect them.

**If the texts match,** the verification succeeded, and the author can set `last_verified` to the day of the check.

**If the eCFR shows different text,** the PDF is an old version and the verification failed. The author should update the references and push a new commit, or change `last_verified` only after the references match the sources again.

**The shortcut to avoid** is moving the date forward without checking. The hub's freshness guide ranks a skill that keeps doing this as worse than one whose date goes stale: "The stale date is honest about what the author did. The bumped date is a claim the user relies on."